SECURITY.md is the file to follow when reporting a security concern about the anthropics/claude-for-financial-advisors repository. The contributing guide sends security concerns there instead of to GitHub issues. An ordinary GitHub issue can still be opened for other matters, but the repository is not actively monitored and issues may not receive a response.